**Our team already uses OpenReplay for more than watching sessions. My understanding is that the OpenReplay plugin for Claude handles the analytics side too, things like funnels and errors. Have I got that right?**

You have. The plugin's Claude Marketplace listing says that, besides searching and replaying user sessions, you can build interactive cards from your OpenReplay data. It gives five uses for these cards: tracking trends, exploring web analytics, mapping user journeys, catching drop-offs with funnels, and monitoring web vitals, errors, and slow queries. A drop-off is a point in a sequence of steps where users leave before finishing, and a funnel is the view the listing names for catching it.